# Sorting exercise: agent definition, session, or repository?

Setting up GitHub work on Claude Managed Agents spreads configuration over three places: the `client.beta.agents.create` call, the `client.beta.sessions.create` call, and the repository's own files. Decide where each requirement belongs, then read the answer.

**"Keep the agent off web search and fetch."** Agent definition. The sample agent `'GitHub Agent'`, on model `claude-opus-5-6`, enables the toolset as a whole and turns off those two tools by name (TypeScript):

```ts
{
  type: 'agent_toolset_20260401',
  default_config: { enabled: true, permission_policy: { type: 'auto' } },
  configs: [
    { name: 'web_fetch', enabled: false },
    { name: 'web_search', enabled: false },
  ],
}
```

**"Make the GitHub MCP server known."** Agent definition, in `mcp_servers`. No authentication goes there.

**"Log in to that server."** Session. A vault stores the GitHub MCP OAuth credential, and `vault_ids` attaches it.

**"Give the agent the code."** Session, through a `github_repository` entry in `resources`.

**"Give it the mobile app and the backend together."** Still the session. One session can hold several repositories. List one entry per repository, and fill in `type`, `url` and `authorization_token` on each, since all three are required.

**"Load the team's skills."** Repository. Skills committed under the root `.claude/skills` directory load when the repository is mounted. Two conditions apply: the sandbox must be a cloud sandbox, and the skills must be present in the state checked out at session start, because discovery runs a single time per session.

Under this split the agent definition contains no GitHub credentials, and each session supplies its own vault and repositories.